Warranty claims at an appliance maker are handled by two regional teams. One reaches Claude through Microsoft's cloud and the other through Google's. A shared dashboard needs each claim summary as JSON with identical keys, and its developer is checking that neither team must parse free text.

Structured outputs on Claude Platform fit this job: a request includes a JSON schema, and Claude's response follows it. On the Microsoft side, the feature is stable on Microsoft Foundry. On the Google side there are two offerings, Claude Models on Google Cloud (Anthropic managed) and Claude Models on Google Cloud (Google managed), and structured outputs are stable on both. The dashboard developer therefore does not need to find out which Google Cloud offering the second team uses before choosing the feature.